The HCPCS Level II checklist in Anthropic's `procedure-coding` skill (anthropics/healthcare repository) includes three items with specific documentation conditions. A-codes cover dispensed supplies such as sterile saline, dressings, trays and ostomy supplies, when the note or supply record names the specific item. U-codes cover high-throughput infectious-disease lab tests, when the lab order or result names the specific assay platform. Specimen collection by facility staff applies to a documented swab or draw that the facility bills separately from the lab test.